Changing a Zoom user's password takes a PUT request to `/users/{userId}/password`, whose operation ID is `userPassword`. Three other user updates also use PUT instead of PATCH: the email at `/users/{userId}/email` (`userEmailUpdate`), the status at `/users/{userId}/status` (`userStatus`) and the presence status at `/users/{userId}/presence_status` (`updatePresenceStatus`). Reading a presence status is GET `/users/{userId}/presence_status`, or `getUserPresenceStatus`. The Zoom plugin in anthropics/knowledge-work-plugins records these operations in its reference for the Zoom Users API.